**What instructions do I send employees so that Claude Desktop picks up our Enterprise Admin Console settings?**

Run through these steps on a test device first, then send them out:

1. Open Claude Desktop and sign in with your work email address.
2. When the app shows "Your organization's Claude settings have changed. Restart to apply them.", click **Restart**. If you belong to another Claude organization and see **Switch and restart**, click that button instead.
3. If the app asks, sign in to your inference provider or gateway.

The third step is conditional, so tell people that the prompt may not appear. That provider or gateway sign-in is separate from the Claude sign-in in the first step.